Showing that a 510(k)-pathway device is substantially equivalent to the predicate it is compared with takes three arguments in a draft protocol: comparable intended use, comparable technology in materials, design and energy source, and comparable performance data. Any differences are set out and justified as having no effect on safety or effectiveness. Claude also identifies the predicate by name, manufacturer, K-number and indications for use. This is part C3, Predicate Device(s), of the clinical-trial-protocol skill in the anthropics/healthcare repository.